**Permission policies on `configs` entries take priority and persist**

A permission policy on a `configs` entry (`Configs` in C# and Go) applies to one tool and overrides the policy of the toolset around it. In Claude Managed Agents on Amazon Bedrock (beta), that policy also survives a round trip: read an entry, send it back in an update, and it keeps the policy it had, even when the same request changes the toolset's policy to something like `always_ask`.